Deshawn runs deployments for a small online shop. Some commands that Claude Code executes for him print API keys in their output, and he would like those keys removed before Claude reads the result.

A Claude Code mod can do this. Mods, launched by Anthropic on October 1, 2026, are small TypeScript functions that hook into the events Claude Code emits as it works. Redacting secrets from tool output before Claude reads it is one of the things a single function can handle.

Anthropic listed three other jobs that one function can do. A mod can rewrite a prompt before it reaches the model. It can block, rewrite, or retry a tool call. It can approve or deny a permission request. Deshawn could therefore write a second mod that blocks a particular tool call altogether.